To see the broker's side of a Microsoft Entra ID sign-in from Claude Desktop on 3P on a Windows computer, use Event Viewer. Expand **Applications and Services Logs**, then **Microsoft**, **Windows** and **AAD**, and select **Operational**. The broker events listed there come from the Windows component that displays the operating system's account picker and issues the Entra token when a sign-in is brokered rather than run in a browser. That component is Web Account Manager, abbreviated WAM.